"Looks good, send it," says a bookkeeper after reading the first email of a four-message campaign to local restaurants. She may not realize that three more messages sit behind it. The outreach-composer skill in Anthropic's small-business plugin calls sending email under the owner's name its highest-consequence action, and it gates sending accordingly.

Claude is told never to send without an explicit yes for that specific batch. Before asking, it must state exactly what will happen: how many messages, to whom, on what schedule, and from which account. Approval for message one is not approval for the sequence. The follow-ups are either confirmed separately or set to draft so that the owner releases each one. The bookkeeper's yes therefore does not release her three follow-ups, which need their own confirmation or her manual release.